**What needs separate planning when leaving Claude Enterprise: restricted models and model access**

An organization that moves from a Claude Enterprise plan to Claude Desktop on a cloud provider, also called Claude Desktop on 3P, has to plan for two kinds of model access. The first is what Anthropic grants to the organization. The second is what the organization's admins let each user pick.

Granted access comes through a verification program, such as the Cyber Verification Program. The organization receives it from the program, and it is then turned on for each platform that the organization uses. Some Claude models are restricted, meaning that they are available only through limited access programs of this kind. The Covered Models page lists them, and the page for each model names the platforms that offer it. An admin whose organization relies on a program or a restricted model today should make it a separate step in the migration plan and allow lead time for it.

Access that admins assign works differently on each side of the move. Custom roles and model access settings are set in the Claude Enterprise organization. In Claude Desktop on 3P, the organization's own configuration decides which models appear in the model picker, so admins should expect to set these up again.

One rule matters during that rebuild. A user who belongs to several groups does not receive a combined model list. Claude Desktop on 3P gives that user the list from the highest-ranked of their policies that sets one. If a higher-ranked policy lists one model and a lower-ranked policy lists three others, the user's picker follows the higher-ranked list alone.